After wallets have been uploaded into TRES, their on-chain data has to be pulled in, a run known as a commit. How long it takes can vary with the number of wallets and their history, so it may not finish quickly. The tres-data-collection-commit skill triggers it, and that skill is what the second step of tres-onboarding, in the TRES Finance plugin for Claude Code, calls.